Ingrid operates an inbox assistant for a wholesale florist. The assistant offers clickable buttons in conversation after conversation, and she notices that the records behind months-old buttons are still piling up. Her habit so far has been to ignore them.

Those records are action instances. In the Actions Specification (v2) of the email-agent demo in the anthropics/claude-agent-sdk-demos repository, a template defines a user-specific operation, and the chat agent creates an instance of it with precise parameters during a conversation. The recommended resource cleanup is to prune old instances periodically.

An instance created by the agent carries its creation time, which shows how old it is:

```typescript
createdAt: new Date().toISOString()
```

Ingrid picks an age limit that suits the florist's work and removes older instances on a regular schedule. The advice concerns instances; the templates in `agent/custom_scripts/actions/` are separate files.